**Q: A research agent I built on the Claude API reads dozens of tool outputs, and the whole job won't fit in the context window. Dropping old outputs scares me, because Claude needs some of those findings later. What fits this case?**

Pair context editing with the memory tool. Context editing (beta, header `context-management-2025-06-27`) offers tool result clearing, which removes older tool results as the conversation grows. The memory tool gives Claude files that it can write to and read back. With both enabled, Claude can record the details that matter in memory files and look them up once the original results are gone.

A multi-file editing job shows the pattern: Claude can maintain a running summary of the changes it has already finished, so that record outlives the cleared tool results.